Lars maintains the Linux and Windows workstations at a research institute. Developers there used `/login` once and have kept working since, so he wants to know where that sign-in is kept.

The institute manages Claude Code in the terminal from the Enterprise Admin Console. Its gateway uses the Entra broker, the operating system's Microsoft sign-in component, so an administrator allowed Claude Code to sign in with the browser instead. With a gateway or an Amazon Bedrock proxy, that browser sign-in stays on the developer's computer, along with a refresh token if Microsoft Entra returns one. On Linux and Windows, Lars will find it in `.credentials.json`, a file that is not encrypted. If the file holds no sign-in on a particular Windows machine, one explanation is that some Windows computers use Windows Credential Manager instead.